Nokuthula Gunawardena reviews saved notes for a warehouse scheduling agent and removes the stale ones. Her worry is timing: a note she read an hour ago may have been rewritten since, and she doesn't want to throw away the newer text by accident.

The Claude API's beta Delete a Memory endpoint handles this with an optional query parameter, `expected_content_sha256`. She passes the content hash she reviewed, written as 64 lowercase hexadecimal characters. The memory is deleted only when its current `content_sha256` matches that value.

```bash
curl "https://api.anthropic.com/v1/memory_stores/$MEMORY_STORE_ID/memories/$MEMORY_ID?expected_content_sha256=$REVIEWED_SHA256" \
    -X DELETE \
    -H 'anthropic-version: 2026-10-21' \
    -H 'anthropic-beta: agent-memory-2026-07-22' \
    -H "Authorization: Bearer $ANTHROPIC_API_KEY"
```

When the two hashes don't match, the API responds with HTTP status 409 and the memory remains untouched. Nokuthula treats a 409 as her signal to look at the note again before deciding.